The Cyber Verification Program is one example of the Anthropic verification programs that open access to Claude Mythos 5.1. An organization requests the model by applying to whichever program covers its use case. Once verified, it gets the same model as Claude Fable 5.1. Specifications and pricing match between the two, including the 1M-token context window, the 128K-token max output and the base price of $10 input / $50 output per million tokens.